Lines, polygons, circles, arcs, dots and text are the pieces Claude uses for any math figure outside a list of nine kinds considered worth drawing with Python. The nine are angles, circles, labelled shapes, clock faces, fraction bars, bar and line charts, grid or dot paper, number lines and coordinate planes. A labelled shape, for instance, may carry side labels, vertex letters or right-angle marks. The list belongs to `rendering/claude-artifact.md`, a file of the `k12-lesson-plan-creation` skill in anthropics/k12-teacher-skills.